The `zoom-apps-sdk` skill, in the partner-built Zoom plugin of Anthropic's knowledge-work-plugins repository, lists six prerequisites for building a web app that runs inside the Zoom client. The app must be configured as the "Zoom App" type in the Zoom Marketplace. It needs OAuth credentials, meaning a Client ID and Secret, with Zoom Apps scopes. A web application is required, with Node.js and Express recommended. The app's domain must be on the Marketplace domain allowlist. Local development calls for ngrok or an HTTPS tunnel, and the backend server needs Node.js 18+.